**Q: Any example of Claude Code speeding up a hackathon build?**

One comes from Brex, the intelligent finance platform. During a company hackathon, Hércules Gimenes, Software Engineering Lead on Brex's Product AI team, used the headless mode of Claude Code, Anthropic's agentic coding solution, to build a sophisticated submission agent. He finished it in just a few hours. Anthropic's October 2025 article on Brex says such work would typically take days of development, and it lists the agent among the surprising use cases that emerged as teams across Brex adopted Claude Code.